Someone building a Claude Code plugin has to decide how to arrange its directories, how to configure the `plugin.json` manifest, where commands, agents, skills and hooks belong, and what to name files. They also need to understand auto-discovery mechanisms and how `${CLAUDE_PLUGIN_ROOT}` gives portable path references. All of these subjects fall within one skill of the plugin-dev toolkit: plugin-structure.